# Questions and answers: common Zoom RTMS connection mistakes

These answers come from the RTMS connection reference in the partner-built Zoom Plugin for Claude (`partner-built/zoom-plugin/skills/rtms/references/connection.md` in Anthropic's knowledge-work-plugins repository), which describes the WebSocket protocol that Zoom RTMS uses to deliver media to an app.

**Can an app connect twice to the same stream?**
No. RTMS permits one connection per stream, and a second connection with the same stream ID kicks out the first. The reference's guard records active connections in a map and checks it before connecting:

```javascript
if (!activeConnections.has(streamId)) {
  connectToRTMS(serverUrl, streamId);
  activeConnections.set(streamId, ws);
}
```

**May keep-alive messages be ignored?**
They may not. A Keep Alive Request (msg_type 12) from the server must be answered with a Keep Alive Response (msg_type 13). The reference code sends back `timestamp: msg.timestamp`, the value taken from the request.

**Will RTMS restore a dropped socket?**
It will not, because there is no automatic reconnection and retry logic is left to the application. The media server has 65 seconds of keep-alive tolerance before it times out, while the signaling server allows 60 seconds to reconnect. The reference's example backs off exponentially on `close`, doubling the delay to a ceiling of 30,000 ms:

```javascript
ws.on('close', () => {
  // Implement exponential backoff
  setTimeout(() => reconnect(), retryDelay);
  retryDelay = Math.min(retryDelay * 2, 30000);
});
```

**Which ID goes into the connection signature for a webinar?**
It is `meeting_uuid`, not `webinar_uuid`. Meetings also use `meeting_uuid`, and Video SDK uses `session_id`. Writing `payload.meeting_uuid || payload.session_id` gets the correct value from the webhook payload of any of these products.